The director of an after-school learning center, Mr. Okafor, wants a math chatbot that behaves like his best human tutors. He has to tell a contractor what "good" means and how to get it from the Claude API.

This is a use case for a system prompt, the plain string passed as `system` to `client.messages.create` that guides how Claude responds. Mr. Okafor's list of wanted behavior has three items. The tutor should start with hints rather than complete solutions, walk students patiently through problems step by step, and show solutions to similar problems as examples. Two behaviors are unwanted: giving direct answers immediately, and telling students to just use a calculator.

The contractor starts from this Python string and passes it with `system=system_prompt`:

```python
system_prompt = """
You are a patient math tutor.
Do not directly answer a student's questions.
Guide them to a solution step by step.
"""
```